To see every custom role in a Claude Enterprise (claude.ai) organization, with its ID, name and creation and update times, request the role list from the Admin API using a key scoped to `read:members`. A response looks like this:

```json
{
  "data": [
    {
      "type": "rbac_role",
      "id": "rbac_role_01CdEfGhIjKlMnOpQrStUv",
      "display_name": "Engineering base",
      "created_at": "2026-03-18T10:01:42Z",
      "updated_at": "2026-05-02T08:55:09Z"
    }
  ],
  "has_more": false,
  "next_page": null
}
```

The request behind it is `GET /v1/organizations/rbac_roles`, which the Python SDK exposes as `client.beta.organization.rbac_roles.list(limit=20)`.